**A first SSH connection prompts or fails in Claude Desktop on 3P**

The first attempt to reach a host that is absent from a user's `known_hosts` may prompt or fail in Code on Claude Desktop on 3P (third-party), even for an administrator-provided connection. The app skips its own host confirmation for those connections, but SSH still verifies host keys. Such a connection can also be the default: with local Code sessions turned off by `disableDesktopLocalSessions`, new sessions use whichever SSH connection comes first in the user's list. Administrators provide these connections through `sshConfigs`.